**Q: We deleted a Slack channel and recreated it. I assumed Claude Tag's Google Cloud access would carry over. Doesn't the agent ID stay fixed?**

It doesn't. When a Slack channel is deleted and recreated, the new channel's Claude Tag agent has a new ID, and so a new token subject. A channel's agent ID can also change when the channel is shared with another workspace in your Enterprise Grid, or when it stops being shared.

In either case, update everything in Google Cloud that names the old agent: the provider's attribute condition, the IAM grants, and any VPC Service Controls rules. Copy the new subject from the channel's **Advanced** tab in Claude's admin settings, and confirm that it starts with your **Subject prefix** before adding it.